Keep rules for ProGuard and R8 are published in a configuration file that comes with `anthropic-java-core`, the core artifact of the Anthropic Java SDK. The SDK uses reflection, and these rules are why it remains usable with both tools. ProGuard and R8 should detect the published rules and apply them automatically. Copying the rules by hand is also possible if it proves necessary.